**OpenSTAAD MCP Server: privacy claims**

The OpenSTAAD MCP Server, a plugin that lets Claude interact with STAAD.Pro models, is described as "Privacy-first" in Bentley Systems' Claude marketplace listing. Bentley states the claim in three short sentences: "All processing happens locally on your machine. No data is sent to the cloud. No telemetry." These statements are Bentley's own description of its server.